**Specialist entries in a coordinator's roster**

A specialist entry in the `multiagent` roster of a Claude Managed Agents (beta) coordinator refers to a full agent. The coordinator is the agent that directs the others, and the roster is the `"agents"` list inside its `multiagent` field. Every specialist is created with its own `model`, `system` prompt and `tools`, which means a team can mix model tiers by role. The Python SDK call below defines a researcher whose toolset is configured with web search and web fetch, and its `id` is what goes in the roster.

```python
researcher = client.beta.agents.create(
    name="prospect_researcher",
    description="Researches what companies in a given segment typically prioritize.",
    model="claude-opus-5",
    system="Given a prospect's industry and size, use web search to find their typical priorities.",
    tools=[{
        "type": "agent_toolset_20260401",
        "configs": [{"name": "web_search"}, {"name": "web_fetch"}],
    }],
    betas=["managed-agents-2026-04-01"],
)
```